Three failures of a Claude summarization request can be repaired by changing the request and sending it again. They arise in on-demand compaction, a beta using the header `compact-2026-09-04`, and the response's `stop_reason` tells them apart. A truncated summary needs a higher `max_tokens` and is reported as `"max_tokens"`. A model that reached for a tool needs `instructions` telling it not to call tools; that case reads `"tool_use"`. A request that left no space for the summarization prompt needs shorter `instructions` or fewer messages, and it reads `"model_context_window_exceeded"`.